**Questions and answers: Pacific Community Ventures, small businesses and good jobs**

*What is Pacific Community Ventures?*
Pacific Community Ventures (PCV) is a mission-driven lender in the Bay Area, of the type called a community development financial institution (CDFI). It supports small business owners overlooked by traditional banks so that good jobs are created, and its research and data work has national reach.

*Why does it concentrate on small businesses?*
Bulbul Gupta, PCV's CEO and President, told Anthropic in June 2026 that half of working Americans are employed at small businesses and that "they are the hardest to reach." These businesses lack big teams or HR resources, and much economic mobility work is aimed at medium and larger companies.

*What does PCV offer the owners?*
It provides affordable capital and mentorship to owners who are largely lower and moderate income. The purpose, in Gupta's words, is economic mobility for them and their workers "through the power of a good quality job."

*Where does feedback come in?*
Gupta said PCV wants to complement what owners lack by giving them a feedback loop. The condition is consent: the owner's and the workers'.

*What happens to the findings?*
Once PCV knows what is and is not working, it aims to shape the ecosystem that shows up for small business owners. Gupta listed capital providers, technical assistance providers, policy makers and other funders as the parties that research-driven insights should influence.

*Does Claude interpret the feedback?*
According to Gupta, it does not. Claude helps PCV reach many more people in its research, while humans on PCV's team carry out the analysis and decide what the feedback means.